**Could someone show a minimal Python snippet that opens a session with an agent I set up in the Claude Console? First time using Managed Agents.**

Call `client.beta.sessions.create` in the Python SDK. Claude Managed Agents is in beta, and the method sits under `client.beta`:

```python
session = client.beta.sessions.create(
    agent="agent_01J8XkN5uT3vHpLqRfWdY2",
    environment_id="env_01K2mPsT7hNwR4jXuLvCqD8",
    title="My first session",
)
```

Note the parameter names. `agent` takes the agent ID that you copied from the Console, and `environment_id` takes the environment ID copied from the same place. The `title` argument here labels the session "My first session". Replace both example IDs with your own values. Managed Agents requires the beta header `managed-agents-2026-04-01` and is available in beta on the Claude API and Claude Platform on AWS.